**Q: Since memories in an Amazon Bedrock memory store have paths like `/projects/foo/notes.md`, I figured I'd fetch and delete them by path. Is that how it works?**

You address a memory by its ID instead. In the Claude API's beta memory endpoints on Amazon Bedrock, a memory (a `BetaManagedAgentsMemory` object) is a text document at a path inside a memory store, but to retrieve, update or delete it you pass the memory's ID. That value appears as `id` in the response when you create the memory with `POST /anthropic/v1/memory_stores/{memory_store_id}/memories`.

The ID stays the same when the memory's path changes. If a memory moves from `/projects/foo/notes.md` to `/archive/foo/notes.md`, the ID you saved at creation still refers to it, so the ID is the value to keep in your own records.